**`client.Beta.Vaults.Credentials.New` as a model for Go naming**

`client.Beta.Vaults.Credentials.New` creates a credential in the Go SDK for Claude Managed Agents (beta). It shows the rules for converting a Python or TypeScript call:

```
client.beta.vaults.credentials.create   // Python, TypeScript
client.Beta.Vaults.Credentials.New      // Go
```

The namespace `client.beta` turns into `client.Beta`, and each name is capitalized. Three verbs change outright: `create` is `New`, `retrieve` is `Get`, and `stream` is `StreamEvents`, not `Stream`. The Go methods for deployments and deployment runs are not yet documented.